Mariam coordinates volunteers for a food bank, and nearly all of her work sits in Google files: a handbook in Docs, a shift tracker in Sheets and a donor presentation in Slides. She is tired of copying passages into a separate chat window and pasting the answers back.

Claude for Google Workspace addresses this. It is an add-on, in beta, for using Claude in Google Docs, Google Sheets and Google Slides. Mariam can bring Claude into each of those apps and have it draft, analyze and build in whichever file she has open, and she can accept or edit any change it makes. The product also works in the other direction: she can work on her files directly in Claude. To get the add-on, she can install Claude from the Google Workspace Marketplace.